A bicycle workshop's repair-estimate tool runs on the Claude API. Its developer tests cheaper settings by typing whatever question comes to mind into each one, so no two trials are comparable.

The cheapest way to clear a tradeoff lever (effort, budgets or model choice) is a minimal eval with three parts:

- **Frozen inputs:** about 20-30 real requests, pulled from production logs or hand-written, identical for every configuration.
- **A judgment per output:** golden answers, a short rubric or an automated checker.
- **A runner:** a script that sends the inputs through one configuration, records each output plus `response.usage`, and reports pass rate and cost per task.

Each configuration is one invocation, so a sweep is a loop. With `run_eval.py` as the developer's own runner:

```bash
for config in current candidate_a candidate_b; do
  python run_eval.py "$config"
done
```

These runs are real API spend, estimated and approved beforehand.